A music school's scheduling system offers an agent a dozen operations, including cancelling lessons and reassigning teachers. The parent-facing assistant only needs to look up open slots, and so far a line in the prompt asks it to ignore the rest. Claude Managed Agents can enforce this in configuration. The `mcp_toolset` entry, which grants access to the tools of one MCP (Model Context Protocol) server, supports an allowlist: `default_config` turns everything off, and `configs` turns the chosen tools back on.

```json
{
  "type": "mcp_toolset",
  "mcp_server_name": "scheduling",
  "default_config": { "enabled": false },
  "configs": [
    { "name": "list_open_slots", "enabled": true }
  ]
}
```

Each `name` is the bare tool name exactly as the server reports it. Here `list_open_slots` stands for the school's own tool. Any tool that `configs` does not list keeps the default and stays disabled.